A token endpoint that replies with a redirect won't complete an automatic sign-in, because Claude doesn't follow it. What arrives is a `POST` with `Content-Type: application/x-www-form-urlencoded` and a body that, apart from client authentication, looks like this:

```
grant_type=urn:ietf:params:oauth:grant-type:jwt-bearer&assertion=eyJhbGciOi...&client_id=your-registered-client-id&scope=read%20write&resource=https://mcp.example.com
```

The body names the JWT bearer grant and includes the signed identity assertion, the client ID, the scope and the MCP server as `resource`. This is the token request of Enterprise Managed Auth, which connects users to connectors on Claude Team and Enterprise plans.